An organization deploying Claude Code can put limits on hooks in two respects through managed settings, the policy that its administrators push to developer machines. If the concern is the URLs that HTTP hooks use, the key to set is `allowedHttpHookUrls`. If the concern is which hooks are able to run in the first place, the key is `allowManagedHooksOnly`.